A genealogy hobbyist's letter-transcription tool lives on an old home server that still runs Python 3.9. She would like to move the tool from a 0.x release of its Claude client to the next major release and assumes that changing one line in the requirements will be enough.

The interpreter has to move too. Version 1.x of the `anthropic` Python SDK needs Python 3.10 or newer, so 3.9 is below the minimum.

The old floor is often written down in several places. She should search manifests, CI configuration, `tox.ini`, `noxfile.py`, `.python-version` and any `Dockerfile` for `requires-python`, `python_requires`, `python-version`, `py39` and `3.9`:

```bash
rg -n -F "3.9"
rg -n -F "requires-python"
```

Each hit that declares 3.9 support conflicts with SDK 1.x, and the server itself needs 3.10 or later.